**Will both divisions get the same activity records?**

Priya runs IT for a logistics group. One division signs in to Claude inside Excel and Word with Claude accounts, and the other reaches Claude through Amazon Bedrock. She wants both divisions' activity in the company's monitoring platform.

Office agents can export traces to a custom OpenTelemetry collector, an endpoint that Priya's team runs to receive telemetry. The export works in both deployment modes, but the modes differ in depth:

- **Claude.ai Enterprise (OAuth)** delivers the full audit trail. It includes user identity (`user.email`, `user.account_uuid`, `organization.id`), MCP server metadata and file upload records.
- **Direct provider deployments** (Amazon Bedrock, Google Vertex AI or a gateway) deliver only the core audit trail of prompts, tool inputs and outputs, and document URLs.

An Enterprise administrator sets `otlp_endpoint` under Organization settings > Office agents. The Bedrock division supplies that key through the manifest URL, Entra ID claims or a bootstrap endpoint.